**Q: Once Cowork is set up, what does Anthropic offer for getting staff trained on it?**

Claude Academy groups its training resources for Claude Cowork into four activities. You can establish a champion program, which recruits and equips department champions. You can design an enablement program, which sequences training, office hours, and self-serve resources for each cohort. You can share Anthropic courses, which are self-paced. And you can explore the AI Fluency behaviors, a framework describing fluent Cowork use that you can coach toward. All four appear under "Train your team" on the Academy's "Set up and govern Cowork" page.